Two minutes of setup, according to the litigation-legal plugin in Anthropic's claude-for-legal repository, is enough to record four things: role, practice setting, side default and active matter count. The role is in-house, firm associate or solo, and the side default is plaintiff or defense. Risk calibration, house brief style and privilege conventions receive working defaults. This is the quick option in the "Quick or full?" question posed by the 3-4 line fork-first preamble of the plugin's `/cold-start-interview` skill.